**Aren't rerouting and escalation the same thing? We track them as one number for our Claude ticket router.**

They are separate metrics with separate targets. Rerouting rate shows how often tickets have to be reassigned after the initial routing. Aim to keep it below 10 percent; top-performing systems reach 5 percent or less. Escalation rate shows how often tickets have to move up to higher tiers of support. Strive for under 20 percent there, with best-in-class systems at 10 percent or less. What the two share is their interpretation: a lower value points to more accurate initial routing. Both are useful whether Claude or a non-LLM system does the routing.